Chidi inherited a Claude Desktop deployment from an administrator who has left the insurance brokerage. He wants to bring the existing third-party inference settings into the Enterprise Admin Console, and the only copy he can find is on a managed laptop where the settings are visible but locked.

The in-app configuration window on that laptop is in read-only mode, which happens when a managed profile sets any key other than app-behavior keys. It shows the deployed values, and its **Export** menu offers **JSON config (redacted)**, a file to import into the Enterprise Admin Console. Chidi exports that file and imports it there. The option requires Claude Desktop 4.23118.0 or later, so he confirms the laptop's app version first.